**There are a few tools I don't want to block in Claude Code, but I'd like it to check with me every single time before it uses them. I believe that's set up through /permissions. Correct?**

Correct. The feature is called ask permissions, and it was added in Claude Code 1.0.72. With it, you can have Claude Code always ask for confirmation to use specific tools. The place to configure it is the slash command you named:

```
/permissions
```

Note that it works for specific tools, so you choose which ones should always require your confirmation.